A home renovation estimator wants short labels on screen that tell customers what Claude is working on while it reasons. The developer sets `display` to `"titles"`, and a teammate tries `"updates"` on another screen. The teammate's request gets a 400 `invalid_request_error` from the Claude API:

```text
thinking.{type}.display: Input should be 'summarized', 'omitted'
```

The `display` value in `thinking` controls what thinking blocks show. This message means that the value is unknown, or that it is `"updates"` and the request lacks the beta.

Each of the two values has its own beta. `"updates"`, for progress updates, needs `thinking-display-updates-2026-08-18`. `"titles"`, for thinking titles, needs `thinking-display-titles-2026-12-01`. Only streaming requests get titles, and not every block gets one. Without a beta, the estimator sends a listed value, `"summarized"` or `"omitted"`.